The flattening guide of the instrument-data-to-allotrope skill, in Anthropic's Bio-Research plugin, describes ASM JSON as "semantically rich but hierarchical". Its reason for flattening ASM is that many systems need flat tables instead of nested documents. Four such uses are listed: LIMS import, with Benchling, STARLIMS and LabWare as the named examples; Excel or CSV analysis; loading into a database; and quick visual inspection of the data.